Recurring work, such as a task that an agent should perform every morning, needs sessions that begin without someone launching them. Claude Managed Agents handles this by running the agent on a cron schedule, which lets the agent start its own sessions. The feature that does so is named scheduled deployments.